**Test plan: a client for Claude Tag setup and lookup requests**

These cases exercise a client of the Claude Tag API, a beta for Claude Enterprise organizations only (header `experimental-claude-tag-2026-10-21`). A Slack channel or workspace counts as "set up" once Claude Tag holds a settings record for it.

**Case 1: repeat a setup.** Call Set Up Slack Channel twice with the same Slack workspace ID and channel ID, both of which are required, and send one setting the second time. Expect `200` on both calls. The second call returns the channel with that setting applied and all others untouched. Fail any client that reads `200` as "newly created".

**Case 2: first channel in a workspace that isn't set up.** Choose a workspace that the organization owns, that isn't set up, and where Claude hasn't been used, since Claude's first use would also set it up. After the first Set Up Slack Channel request there, the workspace should be set up too. No other endpoint does this.

**Case 3: lookup miss.** Filter List Slack Channels by `slack_workspace_id` and `slack_channel_id` for a channel with no record. Expect an empty list, and have the client report "not set up under these IDs". Add a variant for a channel shared with a whole Slack Enterprise Grid, which might be stored under the Grid's ID.

**Case 4: foreign workspace.** Look up a workspace that the organization doesn't own and expect `404`. A Grid workspace that isn't set up produces `404` as well. The client must not print "does not exist", because unowned and nonexistent resources return the same error.

**Teardown.** No endpoint in the Claude Tag API removes a workspace, so the suite can't delete the workspace from Case 2 through the API.